**Q: What exactly do "Inference hooks" in Claude Enterprise look at? A coworker said it's just a log of chats after the fact.**

They act before processing, not after. Inference hooks take whatever your organization chooses to check and send it to an AI security server that you pick. Each item is held until that server returns a verdict, either allow or deny, and only then does Claude process it. Prompts and tool calls are what gets checked by default. Uploaded files can be checked too, along with their Microsoft Purview sensitivity labels (MIP labels), but that file capability is in beta. The feature is available only to Claude Enterprise organizations.